**Contributing from a distant time zone**

Tomás maintains an open-source Model Context Protocol (MCP) server, and live meetings tend to land in the middle of his night. He has opinions on how clients should request scopes but worries that skipping calls makes his input count for less.

The MCP Authorization Interest Group suits him as it is. To take part, he joins the `#auth-ig` channel on the MCP Contributors Discord, then either starts a thread for his topic or joins an existing one. The group's calls are open, but nobody is required to attend them. Asynchronous participation in Discord threads is valued equally with showing up live, so Tomás can write up his experience in a thread whenever it suits him and still be a full contributor.